**Can Claude Cowork handle a project that has several moving parts at once, or do I have to feed it one job at a time?**

It can handle several at once. Claude Cowork, the feature that brings Claude Code's agentic capabilities to a visual interface, lets Claude coordinate parallel workstreams for complex projects. You hand off the multi-step task in the Claude Desktop app, and you don't need a terminal to do it. Cowork is available on all paid plans (Pro, Max, Ultra, Team and Enterprise) in Claude Desktop on macOS, Windows and Linux (beta). If your message box doesn't show "Chat" and "Cowork" options, you have the new Claude experience, where the things Cowork does are available from any conversation and tasks run in the cloud.